A wrapped MCP server, in Claude Managed Agents (beta), is a Model Context Protocol server whose tools are declared on the agent as custom tools and served by a worker in your self-hosted sandbox. The worker holds the connection to the server, but data still flows to Anthropic. Anthropic receives the tool definitions you declare on the agent, the input of each call, and the result your worker posts back.